The `earnings-preview-single` skill in the S&P Global plugin (anthropics/financial-services) begins Phase 6, its verification and calculation step, by having Claude read back ten intermediate files that earlier research phases saved to disk. Three are text files and seven are CSV files, and each is loaded with bash `cat`:

```bash
cat /tmp/earnings-preview/company-info.txt
cat /tmp/earnings-preview/transcript-extracts.txt
cat /tmp/earnings-preview/financials.csv
cat /tmp/earnings-preview/segments.csv
cat /tmp/earnings-preview/prices.csv
cat /tmp/earnings-preview/peer-eps.csv
cat /tmp/earnings-preview/peer-market-caps.csv
cat /tmp/earnings-preview/consensus-eps.csv
cat /tmp/earnings-preview/kensho-findings.txt
cat /tmp/earnings-preview/earnings-dates.csv
```